In a meeting, the product manager, the sales director and the billing lead each quote a different number of customers, and all three believe they are right. The example skill from `data-context-extractor`, in the `data` plugin of Anthropic's repository anthropics/knowledge-work-plugins, addresses this in a section called Entity Disambiguation, which separates the meanings of one business word. For the fictional ShopCo, "customer" can mean three entities:

- A User is a login account that can browse and save items (`CORE.DIM_USERS`, `user_id`).
- A Customer is a user who has made at least one purchase (`CORE.DIM_CUSTOMERS`, `customer_id`).
- An Account is a billing entity, which can have multiple users in B2B (`CORE.DIM_ACCOUNTS`, `account_id`).

Relationships are stated with their join keys. User to Customer is 1:1, with `customer_id` equal to `user_id` for purchasers. Account to User is 1:many, joined on `account_id`.